**What `allowWithoutSandbox: false` does to the sandbox command**

On Team and Enterprise plans, an Owner can add this entry to Claude Code's managed settings:

```
"remoteTools": { "allowWithoutSandbox": false }
```

It changes the result of the command that connects a machine to Claude Science by remote control without the sandbox, the layer that limits which files and sites code can reach:

```bash
~/.local/bin/claude remote-control --only-plugins claude-science --dangerously-skip-sandbox
```

With the block in place, that command stops and shows a message that begins "Your admin doesn't allow". The member then keeps the sandbox on or asks an Owner.